`ip_allowlist_changes_disabled` (403) from the Claude Admin API's beta IP allowlist endpoints means that Anthropic sets the organization's list, so you can read it but not replace it. Contact Anthropic support. Related access errors have other causes. A plain 403 means that an Enterprise Admin API key lacks the scope or that the linked account's role can't manage the allowlist. A 401 means that the credential is missing, invalid, workspace-scoped, or created for a parent organization and not in one of its organizations. 400 `organization_type_not_supported` means that the organization's type isn't served, for example after leaving Claude Enterprise.